A help desk technician at an agency keeps getting vague tickets that say "Claude isn't set up right for me." He has started replying with a long list of questions, but one screen answers most of them. In Claude for Government, the **Account** tab displays four fields, and he can ask each person to read them out:

- **Email**: the address the person signs in with.
- **Organization**: the organization they belong to within the agency's tenant.
- **Role**: what they are allowed to manage.
- **Seat tier**: how much Claude usage they get and which Claude models they may use.

All four values are read-only for the person viewing them, so the technician uses them to route the ticket to whoever can make the change.